**"Project has attached chats": the 409 and its fix**

"Project has attached chats" is the 409 that the Claude Compliance API returns when you delete a classic project (`is_coordinated` is `false`) with chats still attached. Clear it with three calls in order:

```text
GET /v1/compliance/apps/chats?user_ids[]={user_id}&project_ids[]={project_id}
DELETE /v1/compliance/apps/chats/{claude_chat_id}
DELETE /v1/compliance/apps/projects/{project_id}
```

The first lists the project's chats; its `project_ids[]` filter requires at least one `user_ids[]` value, and List organization users supplies those IDs. Repeat the second call for each chat, then retry the project delete with the third.